**Q: Is the OilPriceAPI plugin for Claude just a single price-lookup tool?**

A: No. The Claude marketplace listing for "OilPriceAPI — Oil, Gas & Commodity Prices" counts 26 tools. The listing groups them in a short summary: "26 tools: spot, history, futures, alerts, market briefs." In plain terms, that means tools for current spot prices, for past prices, for futures, for price alerts and for market briefs. Looking up today's price is one part of the set, and the same plugin also covers the historical and forward-looking side of oil, gas and commodity markets.